Retrieving the actual bytes of a file that the assistant made through tool use takes a dedicated request in the Claude Compliance API, because the metadata endpoint for such files returns no content. The request that delivers the binary content is a GET on the file's `/content` path, and the operation is called "Download a Claude-generated file":

```
GET /v1/compliance/apps/chats/generated-files/{claude_gen_file_id}/content
```